Before adding `cache_control` to a Claude Messages API request, a developer can check the model string. Two supported IDs carry a date suffix: `claude-haiku-4-5-20251001` and `claude-opus-4-5-20251101`. The others are `claude-haiku-5-5`, `claude-sonnet-4-6`, `claude-sonnet-5`, `claude-sonnet-5-5`, `claude-sonnet-5-6`, `claude-opus-4-6`, `claude-opus-4-7`, `claude-opus-4-8`, `claude-opus-5`, `claude-opus-5-5`, `claude-opus-5-6`, `claude-mythos-preview`, `claude-mythos-5`, `claude-mythos-5-1`, `claude-mythos-5-2`, `claude-fable-5`, `claude-fable-5-1` and `claude-fable-5-2`. All of them are listed as supporting prompt caching.